While exposing a law library's plain-text case notes through a Model Context Protocol (MCP) server, Adaeze copied the shape she used for message text and added `"type": "text"` to each file's contents. A reviewer asked where that field came from.

The text of a resource has its own type in MCP schema version 2026-07-28: `TextResourceContents`. It requires `uri`, the URI of the resource, and `text`, a string. It optionally takes `mimeType`, the resource's MIME type if known, and `_meta`. It defines no `type` field. The `type: "text"` marker belongs to `TextContent`, the separate object for text provided to or from an LLM.

```json
{
  "uri": "file:///notes/case-summary.txt",
  "mimeType": "text/plain",
  "text": "Summary of the ruling"
}
```

Adaeze removes `type` and makes sure every note carries its `uri`.